Review your company's agreements before telling Anthropic that an organization processes no protected health information. With a Business Associate Agreement plus Legacy Zero Data Retention, make no such confirmation for the current organization, by Verification Portal or by account team, and use a new organization. Whichever organization Anthropic records as not processing that information can't have HIPAA readiness. That record, together with accepted terms, is needed before an organization on Claude Models on Google Cloud (Anthropic managed) gets access to Enterprise Frontier Safeguards, currently in beta.